A bookkeeper serves three clients who each use different accounting software, and he wants to know what gets pulled from each one during a monthly close.

Step 2 of the month-end-prep skill in Anthropic's small-business plugin fetches two things. One is the target month's Profit & Loss (P&L) report: revenue, COGS, gross margin, operating expenses and net income. The other is the register, which each ledger defines differently. In QuickBooks it is the transaction list, covering every income and expense line. In Xero it is bills, invoices and the bank-transaction queue, and that scope is stated in the close packet the skill exports. In Zoho Books it is invoices, expenses and purchase orders. His Zoho Books client has one more difference: the P&L itself comes from an export, because the connector has no report endpoint.